**Daily brief: how credentials reach Slack and GitHub**

The Daily brief quickstart on Claude Managed Agents calls Slack from the sandbox shell with `curl`. Its bot token is stored as a vault credential, so what the agent sees in `$SLACK_BOT_TOKEN` is a placeholder. The real token is substituted at egress, as the request leaves, and only on requests to `slack.com`. GitHub takes a different route: it is reached through its MCP server, using the read-only token held in the same vault.